**Q: So the Wrench Board guy actually has a background fixing electronics himself, right?**

He does. Alexis Chapellier, from Reignier-Ésery, France, spent years fixing electronics before he created RepairMind, an AI-powered management platform for repair shops. Wrench Board was his entry in Anthropic's virtual Built with Opus 4.7 Claude Code hackathon, where it won second place. The tool helps independent technicians figure out complex repairs. Chapellier pointed to that background himself when he called the hackathon "proof that a self-taught person coming out of a repair shop can ship an ambitious system in five days."